**`IReadOnlyDictionary<string, JsonElement>`: the type of tool input (C#, beta)**

`IReadOnlyDictionary<string, JsonElement>` is the type of `BetaToolUseBlock.Input`, the property that carries the arguments of a tool call in a beta Claude API response. Keys are the argument names. Values are `JsonElement` instances, so reading one with the Anthropic C# SDK takes two steps: index by key, then call the extractor that fits the value, such as `GetInt32()` or `GetString()`.

```csharp
if (block.TryPickToolUse(out BetaToolUseBlock? tu))
{
    int a = tu.Input["a"].GetInt32();
    string s = tu.Input["name"].GetString()!;
}
```